A formulation scientist has twenty designed binders and time to examine only a few. Several charge numbers sit in the report, and he needs to know which one should worry him.

According to the binder-gauntlet back-tests page in Anthropic's anthropics/life-sciences repository, the charge signal that deserves a look is a design beyond every reference protein on either of two descriptors. One is the fraction of charged residues (D, E, K, R), which spans 0.13 to 0.34 across the 24 references. The other is the size of a charged surface region: the largest positive region spans 145 to 687 Å² and the largest negative region 172 to 582 Å² across the 18 references with a structure.

The reason given is that large charged patches are a recognised non-specificity and clearance flag for antibodies. They are untested for the miniprotein format, so he should treat an outlier as something to inspect.